Wen runs a tutoring agent and has just let a reorganization job finish. Opening the agent's usual store of memories, she finds it exactly as messy as before and assumes that the job did nothing.

Most likely the result is somewhere else. In the Claude API's Dreams API (research preview), a dream is an asynchronous job that reads a memory store and past sessions and writes a reorganized version. By default it writes that result to a new memory store and doesn't change the input memory store. The dream's `outputs` field holds `memory_store` entries with a `memory_store_id`, which is where Wen should look.

If she would rather have the original store itself rewritten, the setting is `output_behavior`. With it set to `update_existing`, the dream writes its result into the input memory store instead of a new one.